Reviewing a deployment for a photo-caption service, an engineer notices that `GOOGLE_CLOUD_PROJECT` points at the project that stores the images, while Claude was set up in another one. A colleague has patched around it by assembling the full endpoint address by hand.

A single variable solves this. When no project is passed at creation, the beta SDK client for Claude Models on Google Cloud (Anthropic managed) looks in this order:

1. `ANTHROPIC_GOOGLE_CLOUD_PROJECT`
2. `GOOGLE_CLOUD_PROJECT`
3. The project that Application Default Credentials reports, if the credential type carries one

```bash
export ANTHROPIC_GOOGLE_CLOUD_PROJECT="my-project-id"
```

Since that variable is read first, the other can stay as it is. The hand-built address is unnecessary too. The client reads a base URL from `ANTHROPIC_GOOGLE_CLOUD_BASE_URL`, and when that is unset it derives the URL from the project, location and workspace ID.